**Who handles a 403 on an EFS mark**

Whether a 403 error needs follow-up depends on how the platform's customers get Enterprise Frontier Safeguards (EFS). Platforms whose customers apply to Anthropic directly can leave it alone, since marking customers as eligible isn't part of their role. Every other platform that receives a 403 on a request to mark a customer should take the error to its Anthropic account team.